**AWS CLI command for the Bedrock account retention mode**

*What's the exact CLI call to set retention so non-EFS customers can use Claude Fable models?*

Run `put-account-data-retention` with the mode `aws_review`:

```bash
aws bedrock put-account-data-retention --mode aws_review --region us-east-1
```

A platform on Amazon Bedrock needs this account setting to serve Claude Fable models or Claude Opus 5.6 to end customers who don't use Enterprise Frontier Safeguards (EFS). The example covers `us-east-1`. Change `--region` and repeat the command for each other Region you use.

Take care not to confuse it with `put-project-data-retention-storage`. That command saves a bucket and key on the project of an end customer who uses EFS, whereas `put-account-data-retention` sets the mode on your account.